A build engineer launches Claude Code from a wrapper script that passes along only a short list of environment variables. She wants to know which of them the pane showing uncommitted changes looks at, so she can decide what the script should forward.

That pane is the `diff` mod, a plugin built into Claude Code that provides `/diff`. Its hooks are functions of the form `($, e, next)`, and it reads the environment through `$.env.get`. It reads three variables this way:

- `CLAUDE_CODE_DISABLE_FILE_CHECKPOINTING`
- `CLAUDE_CODE_SESSION_KIND`
- `HOME`

Those three names are what she needs to compare with her script's list. Settings reach the `diff` mod through a separate call, `$.settings.read`, which is distinct from its environment reads.